**Q: Is `attributionProject` in Claude Code another of those git trailer options?**

No. Despite the similar name, `attributionProject` concerns usage reports, while commit and pull request text is handled by the `attribution` setting. `attributionProject` names the claude.ai Project that your Claude Code usage is reported under, and it can go in any settings file: user, project, local, or managed.

There is a companion key for organizations. `attributionProjectPolicy` sets the organization's default Project for usage reports. That one is managed-only, so it goes in the settings the organization deploys and not in `~/.claude/settings.json`, `.claude/settings.json`, or `.claude/settings.local.json`.